JWTs that include a `jti` claim, which GitHub Actions tokens do, are single-use by default in Anthropic's workload identity federation. A CI job that reaches the Admin API through `ANTHROPIC_IDENTITY_TOKEN_FILE` therefore has to write a new JWT to that file ahead of every new process and every refresh. Where the job consists of several `ant` CLI commands, a federation profile is the better fit, since it keeps the access token from one command to the next.